Updating or deleting Zoom Rooms signage content does not call for an `update` or `delete` OAuth scope, according to the Zoom Rooms Content table of the Zoom plugin's granular scopes reference in anthropics/knowledge-work-plugins. No such signage scope is listed there. Changes of every kind, whether an add, an update or a removal, use a `write` scope such as `zoom_rooms:write:digital_signage_library_contents:admin`, which leaves `read` and `write` as the only two actions for Digital Signage library endpoints.